An alias name, an alias ARN, and a bare key ID can each point to a KMS key, yet any of the three makes the Claude Console's **Test setup** fail when it is used in your bucket's default encryption. Check this when you build an Amazon S3 bucket with your own tooling for Enterprise Frontier Safeguards (beta) customer-owned storage. The form that the bucket's default encryption must use is the key ARN.